**Four Claude Code loop types compared by what the user hands off**

Delba de Oliveira and Michael Segner close their June 30, 2026 article "Loop engineering: Getting started with loops" with a summary that sorts loops into four types. A loop, in the Claude Code team's definition, is an agent repeating cycles of work until a stop condition is met. The summary distinguishes the types by the piece of work that the user hands off.

| Loop | You hand off | Use it when | Reach for |
|---|---|---|---|
| Turn-based | The check | You're exploring or deciding | Custom verification skills |
| Goal-based | The stop condition | You know what done looks like | `/goal` |
| Time-based | The trigger | The work happens outside your project on a schedule | `/loop`, `/schedule` |
| Proactive | The prompt | The work is recurring and well-defined | All of the above, and dynamic workflows |

Turn-based and goal-based loops both begin with a prompt from a person. They differ in how they end. A turn-based loop stops when Claude judges that it has completed the task or needs more context, while a goal-based loop stops when the goal is achieved or a maximum number of turns is reached.

A time-based loop starts on an interval that the user specifies. The `/loop` command re-runs a prompt on the user's computer, and `/schedule` moves the loop to the cloud as a routine.

The proactive loop is triggered by an event or schedule with no human in real time. It is the only type whose tool list includes everything else in the summary: custom verification skills, `/goal`, `/loop` and `/schedule`, together with dynamic workflows, which orchestrate agents. The article labels `/schedule` and dynamic workflows as research previews.